In Rust, support for Claude Models on Google Cloud (Anthropic managed) comes through a Cargo feature of the `anthropic` crate, enabled with `cargo add anthropic --features google-cloud`. The feature name uses a hyphen, while the module path uses an underscore, `google_cloud`. A program that wants this platform's beta client obtains it from `from_env()` on `anthropic::platforms::google_cloud::Client`:

```rust
anthropic::platforms::google_cloud::Client::from_env()?
```